`anthropic-version` and `anthropic_version` differ by a single character, and each belongs to a different Claude offering on Google Cloud. The hyphenated name is an HTTP header, sent to Claude Models on Google Cloud (Anthropic managed), whose request format is the same as the Claude API's. The underscored name is a field in the request body, sent to Claude Models on Google Cloud (Google managed). Both carry the API version.

```text
anthropic-version   header               Anthropic managed
anthropic_version   request body field   Google managed
```